"If it misbehaves on Tuesday, we just put the old version back," says the product owner of a dental-supply reordering agent. The update is scheduled for Sunday night, and orders will flow through all of Monday.

That promise is too simple for self-hosted Claude Managed Agents. The upgrade to release 0.20.0 includes a migration, meaning a change to the database schema, and the migration can't be reversed. Going back might require restoring a backup, and a restore loses everything written since the backup was taken. With a Sunday backup and a Tuesday restore, Monday's data on the server would be gone.

The team should plan for that loss before approving the date. It should also hold on to the old archive, the old images and the old settings once the new release is prepared, since a rollback depends on them.